A security analyst at a manufacturing firm is asked to provision credentials for a small internal script. The script's only purpose is to stop employees from asking for certain Claude integrations, and he wants to know which kind of key and which permission to hand over.

The script calls the Set Connector Request Block endpoint, `POST /v1/organizations/connector_request_blocks/{directory_connector_id}`, which blocks one directory connector for the organization. Its accepted credential is an Admin API key with the `write:connector_requests` scope. The key goes in the authorization header, next to the required beta header:

```bash
-H 'anthropic-beta: ce-connectors-2026-09-16' \
-H "Authorization: Bearer $ANTHROPIC_API_KEY"
```

The firm must be a Claude Enterprise organization. The Connectors API is in beta and is not available to Claude Platform (Claude Console) organizations or to organizations with HIPAA readiness enabled.